Another organization's settings, its OpenTelemetry collector included, can apply in Claude Code on a developer's machine instead of yours. This happens when the computer carries no managed settings and the developer signs in to a second organization that is set up for the terminal through the Enterprise Admin Console in the same way. No administrator access is needed for the switch. To limit it, add `forceLoginOrgUUID` or `allowedAdminConsoleOrgUUIDs` to the managed settings on that computer.